**Decision guide: local timezone or UTC for a scheduled deployment**

The `timezone` of a Claude Managed Agents scheduled deployment (beta, `managed-agents-2026-04-01`) determines how its cron schedule treats daylight saving time (DST). Two questions settle the choice.

**Do people expect the job at a fixed local hour?** Then pick their IANA timezone. Schedules match wall-clock time literally: `"0 20 * * *"` with `America/New_York` fires at 8:00 PM New York time in winter under EST and in summer under EDT, with no seasonal edit.

**Would a lost or doubled run do damage?** Then look at the hour. On the spring-forward day, some local times never appear on the clock (2 AM is the usual example), and a firing set for such a time is skipped. On the fall-back day, some local times appear twice, and the deployment fires for both.

| Job | Choice |
|---|---|
| Evening digest for a New York team | Local timezone, since 8 PM is clear of the changeover |
| Overnight ticket filing that must run exactly once | Local time outside 1-3 AM, or UTC |
| Frequent job that must run through the night without gaps or repeats | UTC |
| Overnight job where a skip or repeat is harmless | Either |

After creating the deployment, read `schedule.upcoming_runs_at` to verify that the listed times match the intent. Neither choice makes those times exact start moments. They mirror the configured schedule, whereas actual execution is jittered for load distribution by as much as 15% of the interval between runs, with a floor of 5 seconds and a cap of 9 minutes. For a daily job, 15% of the interval is far above the cap, so 9 minutes is the limit.